`/.well-known/oauth-protected-resource/<your-mcp-path>` and `/.well-known/oauth-protected-resource` are the two routes where an MCP server using lazy authentication with Claude should serve its protected resource metadata, the RFC 9728 document that names the MCP endpoint and its authorization server. The path-suffixed variant comes from RFC 9728 section 3.1, and clients try it first when the MCP URL has a path such as `/mcp`. The example TypeScript Express server returns the same document from both:

```ts
app.get("/.well-known/oauth-protected-resource", (_req, res) => {
  res.json(protectedResourceMetadata());
});

app.get("/.well-known/oauth-protected-resource/mcp", (_req, res) => {
  res.json(protectedResourceMetadata());
});
```